An old design note for a grant-writing assistant says: "Use Claude Sonnet 4.5, because it keeps track of how much room it has left." A new maintainer picks up the project and wonders whether that advice can still be followed.

The note describes context awareness, the ability to track the remaining context window during a conversation, which only Claude Sonnet 4.5 and Claude Haiku 4.5 have. Availability now depends on where the assistant runs. Claude Sonnet 4.5 is retired on Anthropic-operated platforms, and Anthropic's model deprecations page lists its retirement date and recommended replacement. Partner-operated platforms set their own retirement schedules, so a deployment on one of them has to follow that partner's timeline. If the assistant moves to any model outside those two, it gets no context awareness tags; task budgets, in beta on supporting models, provide an explicit budget there.